A computer science student building a meeting-notes app for a capstone project has her Zoom app's client ID and client secret copied into a text file. She cannot tell where the library expects to find them or what the settings must be called.

For the official `@zoom/rtms` SDK, which receives Zoom RTMS media such as audio and transcripts, the SDK Quickstart in the partner-built Zoom plugin (anthropics/knowledge-work-plugins repository) puts both credentials in a `.env` file as environment variables. `ZM_RTMS_CLIENT` holds the client ID, and `ZM_RTMS_SECRET` holds the client secret. She creates the file and replaces the two placeholder values with her own:

```bash
# .env
ZM_RTMS_CLIENT=your_client_id
ZM_RTMS_SECRET=your_client_secret
```

The quickstart's code examples then create clients with `new rtms.Client()` and pass no credentials in that call.